Visitors to a science museum type comments at a kiosk, and staff review them weekly before publishing. The developer moderates them in groups with `claude-haiku-4-5-20251001` on the Claude API and gets back JSON whose entries hold `id`, `categories` and `explanation`. Staff want to read the offending comment too, and the developer is considering asking Claude to copy each one into its answer.

No copy is needed. In batch moderation, where every message in the prompt is tagged `<message id={idx}>` using `enumerate`, the `id` corresponds to the message's position in the batch. It works directly as a list index in Python:

```python
for violation in response_obj["violations"]:
    print(f"""Comment: {user_comments[violation["id"]]}
Violated Categories: {", ".join(violation["categories"])}
Explanation: {violation["explanation"]}
""")
```

Here `user_comments` is the list that was sent, and `response_obj` is Claude's parsed JSON reply.